The refrigerator at a trial site failed overnight last year, and the hospital pharmacist found nothing in the study plan about what to do with the vials. For the next study she wants that gap closed. Anthropic's clinical-trial-protocol skill, in the anthropics/healthcare repository, directs Claude to cover it in protocol Section 6.3 through procedures for temperature excursions, meaning breaches of storage conditions. Storage requirements there begin with a temperature range, with examples of 2-8°C, room temperature 20-25°C, or frozen at -20°C. Claude also states light protection ("Store in original carton to protect from light"), humidity considerations, the storage location, shelf life, beyond-use dating after reconstitution, and stability data supporting the conditions. Section 6.3 further covers checking expiration before dispensing and the use window after preparation, either immediately or within a stated number of hours.